An amateur esports league gets a webhook each time its nightly standings agent is launched. To learn the details, the Python handler currently lists the whole launch history and guesses that the newest entry is the right one.

No guessing is needed with Claude Managed Agents (beta, `managed-agents-2026-04-01`, a header the SDK sets automatically for these calls). A deployment run is the record of one trigger attempt of a scheduled deployment, and a `deployment_run.*` webhook event names its run in `data.deployment_run_id`. The handler passes that ID to `retrieve`:

```python
run_id = event["data"]["deployment_run_id"]  # event: parsed webhook payload
run = client.beta.deployment_runs.retrieve(run_id)
print(run.session_id or run.error.type)
```

The full record holds the created session's ID on success or an `error` on failure. Only scheduled runs emit `deployment_run.*` events; manual runs do not, so launching one by hand will not exercise this handler.